**`ClusterSPIFFEID`**

`ClusterSPIFFEID` is a custom resource for declaring SPIRE registration entries, the mappings from a workload's runtime selectors to its SPIFFE ID. It is an option on clusters running spire-controller-manager. On such a cluster, the entry required by a workload that calls the Claude API through Workload Identity Federation can be declared with this resource, with no direct call to `spire-server entry create`.